A note such as "Here's the result" attached to tool output looks harmless, but it is a common cause of empty replies from the Claude Messages API. This Python message shows the mistake:

```python
{
    "role": "user",
    "content": [
        {"type": "tool_result", "tool_use_id": "toolu_123", "content": "6912"},
        {"type": "text", "text": "Here's the result"},  # remove this block
    ],
}
```

The extra text establishes that the user speaks after every tool use, so Claude follows suit and stops with `end_turn` and no content. The fix is a user message that holds only the `tool_result` block.